**Which terms apply when Claude is reached through another provider**

The route by which someone reaches Claude decides which terms govern that use. With Anthropic's commercial products, such as the Claude API or Claude for Work, accepting Anthropic's Commercial Terms of Service also accepts its Data Processing Addendum (DPA). When the route instead runs through a third-party platform or service provider, the governing document for those cases is the third-party platform's terms of service.